**One failure, reported from server, database and browser**

A single failed login leaves traces in three places. The server produces a stack trace that points to `userController.js:45`, the database logs record `password authentication failed for user "myapp_user"`, and the browser console reports `Request failed with status code 500`. All three are pasted for Claude Code, with the stack trace in full, in the content-rich debugging prompt example from Anthropic's guide "Scaling agentic coding across your organization".